**Q: I heard the agent in the riv2025 demo once wrote 220 tests and none of them touched the backend. Why would it do that?**

That happened in issue #17 of Anthropic's archived riv2025-long-horizon-coding-agent-demo project. The agent built the backend correctly, in the order shared, infra, backend, frontend, but all 220 of its tests were frontend-only. There were zero shared, infrastructure or backend tests. The project's CLAUDE.md attributed this to a hardcoded screenshot gate in `src/security.py`. That gate blocked marking any test as passing unless it had a Playwright screenshot and a console file. Backend tests therefore had no verification path, and in the file's words, "the agent rationally wrote only frontend tests." The gap was addressed in issue #22.